Luis runs a long refactoring agent on the Claude Agent SDK and is careful about how much he puts into the conversation. He wants many checks and logging steps around tool calls, but he hesitates, assuming each one takes room from the code that Claude has to read.

Hooks don't carry that cost. They are callbacks that fire at points in the agent loop, such as `PreToolUse` before a tool executes and `PostToolUse` after it returns. They run in Luis's application process, not inside the agent's context window, so they don't consume context. That differs from tool definitions, each of which takes context space. Luis can place his input validation in `PreToolUse` and his output logging in `PostToolUse` without shrinking the space left for the refactoring work. Both the Python and TypeScript SDKs support these events.